**I'd like to show users how Claude reasoned before it answered. My app talks to Claude with the OpenAI SDK. Which response field holds that?**

None of them. Responses from Claude's OpenAI SDK compatibility layer leave out Claude's thinking. That holds whether thinking is on by default, as on Claude 5 and later models and Claude Mythos Preview, or you enabled it yourself with a `thinking` field on another model such as Claude Sonnet 4.6. You read the answer from `choices[0].message.content`, and no thinking comes with it. The native Claude API can return summarized thinking, so that is the interface to use for the feature you describe. Anthropic recommends the native API for access to the full feature set, thinking included.